**Q: Does every deployment of a Claude Enterprise MCP tunnel need a fresh CA? We bring our own certificates.**

No, you can reuse a certificate authority (CA) that you already created for the same option. The conditions differ slightly:

* **Your own CA:** reuse it if it's active on the tunnel and setup hasn't refused it, as when several clusters share it. Take its `ca.crt` and `ca.key`.
* **Your own server certificate:** reuse it if it's active on the tunnel. Take its `ca.crt`. A new CA would take one of the tunnel's two places.

In both cases, skip creating the CA and skip adding it to the tunnel with an Owner. The remaining steps still apply, such as running setup for the first option, or issuing and checking `tls.crt` and `tls.key` for the second.